**Q: Moved my Claude API agent to adaptive thinking. Do I still need to switch on thinking between tool calls separately?**

You don't. Thinking between tool calls, including after tool results arrive, is called interleaved thinking, and it's automatic whenever a request uses adaptive thinking, the mode in which Claude determines its thinking allocation dynamically.

The automatic behavior belongs to adaptive thinking only. If some of your requests still use manual extended thinking, interleaved thinking support there depends on the model, so check each model you call. A request without interleaved thinking gets a text-only reply to a `tool_result`, with no further thinking until the next `user` message.